**Q: We run a private catalog of MCP servers and want to match the official registry's API. I've been assuming v1 of that spec is already locked down. Right?**

The charter of the MCP Registry Working Group treats that as a goal. One of its success criteria is that the Registry API v1 specification is finalized and stable, while its work item for Registry API v1 general availability (GA) has the status Ideating, with both the target date and the champion marked TBD. The specification matters for a setup like yours because it is the OpenAPI spec that defines how any registry, official or private, exposes Model Context Protocol server metadata. The working group owns that spec.